Diego runs IT for a game studio and wants to see which of its GitHub accounts Claude Tag can be tied to. A colleague told him to click a button named Connect, but his screen shows no such button.

On **Organization settings > Git providers**, the button beside the **GitHub** heading reads **Connect** at first and **Add organization** once a GitHub account is connected, so Diego's studio already has one connected. For a first connection, an admin clicks **Connect** and completes the GitHub authorization.

After authorization, the table in the **GitHub** section lists the GitHub accounts the Claude GitHub App is installed on. The **Type** column reads **Organization** or **Personal**. The **Status** column shows **Connected** for an account already linked to the Claude organization and **Not linked** for one that still needs linking.